A Zoom access token that already exists does not pick up scopes added to the app later. For that reason, enabling the scopes in Marketplace is only half of the remedy when the Zoom REST API says scopes are missing, as in the message "does not contain scopes". The other half is getting a new token once the scopes are enabled. Both actions are mandatory in the Token + Scope Playbook, which belongs to the rest-api skill of the partner-built Zoom plugin for Claude.